**Writing up a paper from data I ran through the nextflow-development skill. What should I cite?**

Cite the nf-core pipeline that you used. The nextflow-development skill, from the bio-research plugin in Anthropic's knowledge-work-plugins repository, says that anyone publishing results should cite the appropriate pipeline. The citations are available in the `CITATIONS.md` file of each nf-core repository. For an RNA-seq analysis with version 3.22.2 of rnaseq, the skill gives this example address: https://github.com/nf-core/rnaseq/blob/3.22.2/CITATIONS.md. For variant calling or ATAC-seq work, use the same file in the sarek or atacseq repository.